**Q: Zoom Video SDK, Windows: which classes for subsessions, and which for file transfer?**

Four classes cover subsessions and three cover file transfer, according to the Windows API reference in the partner-built Zoom plugin from Anthropic's knowledge-work-plugins repository. The subsession group has `ISubSessionKit` (subsession kit), `ISubSessionUser` (subsession user), `ISubSessionUserHelpRequestHandler` (help request handler) and `IZoomVideoSDKSubSessionParticipant` (subsession participant). Only the last of these uses the `IZoomVideoSDK` prefix. For moving files, `IZoomVideoSDKFileTransferBaseInfo` is the file transfer base info, `IZoomVideoSDKSendFile` is the send file interface, and `IZoomVideoSDKReceiveFile` is the receive file interface.